Writing a Go service that drafts tide-and-weather briefings for marinas, a developer on Azure Kubernetes Service (AKS) needs to know which login call comes first and what the Anthropic client should receive.

With Entra-mediated Workload Identity Federation (WIF) for the Claude API, the order is fixed. In hop one, the service reads the Kubernetes-projected service account token from the path stored in `AZURE_FEDERATED_TOKEN_FILE` and redeems it with a federated `client_credentials` grant at:

```
https://login.microsoftonline.com/<TENANT_ID>/oauth2/v2.0/token
```

Microsoft Entra ID answers with an Entra-issued access token. In hop two, that token becomes the identity token for the Anthropic SDK. The Go SDK takes it through `option.WithFederationTokenProvider()`; the Python equivalent is `identity_token_provider`. The SDK then handles the Anthropic exchange and refresh loop. The projected token is not Entra-issued, so on this path it goes to Microsoft's endpoint rather than to the SDK.